**Decision Guide: Early Choices for a Claude RAG Project**

A team wants Claude to answer questions about its internal documents. Retrieval Augmented Generation (RAG) does this by finding relevant passages and giving them to the model. Three early decisions are addressed by reference answers in the Claude Cookbook's RAG guide, published July 2, 2024.

**Should we fine-tune or engineer prompts?**
Prompt engineering has two advantages here. First, it keeps the model's general knowledge intact, while fine-tuning risks catastrophic forgetting, meaning the loss of that general knowledge. Second, prompt engineering is more effective at helping a model understand and use external content. Retrieved documents are external content, so a team that depends on retrieval benefits directly from the second advantage.

**Which `input_type` should we pass when creating embeddings?**
The guide's pipeline uses embeddings from Voyage AI with an in-memory vector database. The embedding parameter `input_type` states what kind of text is being embedded, and it has two possible values.

| Text being embedded | `input_type` value |
|---|---|
| A question used to search | `"query"` |
| A passage from the knowledge base | `"document"` |

**What should we do before evaluating Claude?**
Two preparation steps are named: develop your test cases, and review Anthropic's guide to developing test cases. Building a strong input prompt is not the second step in that reference answer. When Claude 3 Haiku offered it in place of reviewing the guide, the judge model in the recorded evaluation, Claude 3.5 Sonnet, marked the answer incorrect.